**What shapes the size of a tool batch**

A batch is the set of `tool_use` blocks that Claude returns in a single response of the Messages API. Claude 4 and later models make parallel calls by default when a request benefits from several tools. Two things under the developer's control influence how often that happens: the conversation history and the prompt.

The history comes first because it is the most frequent culprit. When an application answers a two-call turn with two user messages, each carrying one `tool_result`, the pattern "teaches" Claude to steer away from parallel calls. All results for a turn belong in one user message.

The prompt is the second influence. Default prompting might not be sufficient, and the remedy is a stronger system prompt wrapped in `<use_parallel_tool_calls>` tags. Its opening sentence reads:

```text
For maximum efficiency, whenever you perform multiple independent operations, invoke all relevant tools simultaneously rather than sequentially.
```

The rest of that block tells Claude to prioritize parallel calls and offers examples, such as reading 3 files with 3 simultaneous calls.

Prompting can also work in the opposite direction. If batches contain calls that rely on one another, this system prompt line reduces how often they show up together:

```text
Only batch tool calls that are independent of each other.
```

A single number shows whether parallel calls are occurring. Take the responses that contain at least one `tool_use` block, count the `tool_use` blocks in them, and divide by the number of those responses. Text-only responses stay out of the denominator. A result above 1.0 indicates working parallel calls, while exactly 1.0 means that every tool-calling response held a single call.